**Our organization has zero data retention. Does that rule out OpenTelemetry export from the Claude API?**

It doesn't. OpenTelemetry export from the Claude API is eligible for zero data retention (ZDR), though restrictions apply to Covered Models. A span has the same ZDR eligibility as the feature that produces it, so check the features whose activity you are tracing. HIPAA organizations can export metadata.

Spans produced by an SDK take their own path: they go directly from your environment to your exporter. Once data has been delivered, the service you chose holds it, outside Anthropic, under that service's retention and access controls.